Orders at Ingrid's online tea shop dropped last month. Her totals show plenty of product views and few completed purchases, but she is unsure whether shoppers are really leaving or her numbers are being recorded wrongly.

For a shop on Wix Stores, the `wix-stores-conversion-funnel-diagnostics` skill takes on this question. It belongs to the WiX Stores Sales & CRO - Automations.app plugin, which is listed in the Claude marketplace. The skill diagnoses why a Wix Stores store is not converting, and it works from two inputs: the store's URL and aggregate funnel data. Its description names three tasks. It finds the step that is losing sales, it distinguishes tracking issues, and it recommends a measured fix. The second task speaks to Ingrid's doubt about her numbers. She would bring her shop's address and her aggregate funnel figures.